A patent attorney has four inventions waiting to be written up and several examiner letters to answer. He wants software that produces a first version he can then revise himself.

Solve Intelligence offers AI patent software for IP (intellectual property) teams and legal professionals. Anthropic's "Powered by Claude" directory, a curated list of businesses that use Claude, lists it under Communications. According to its listing, over 400 IP teams across 6 continents use the software for patent application drafting, prosecution, claim charts and invention harvesting.

The listing says its AI assistant puts patent attorneys "in the driving seat." It generates first drafts of applications, crafts office action responses, analyzes prior art and streamlines invention capture. The first two tasks cover the attorney's unwritten applications and unanswered letters.